A university press office runs on Claude Enterprise (claude.ai), and its lone developer is building a staff portal that invites newcomers, sorts people into teams, caps spending and shows usage. He has asked for an `sk-ant-admin` key.

Claude Enterprise organizations use a different credential: a scoped key that the primary owner creates in claude.ai with the scopes matching the calls. That kind of key covers members and invites, usage and cost analytics (beta), and the Enterprise-only endpoints. Current SDK releases have those under `client.beta.organization`:

- groups and group members, read and write: `.rbac_groups`
- custom-role reads, which use the `read:members` scope: `.rbac_roles`
- spend limits: `.spend_limits`
- the Claude Enterprise Analytics API: `.analytics`

Usage and cost analytics (`.analytics.usage`, `.analytics.cost`) is a separate API that shares the accessor and needs a `read:analytics` key. The API can assign only the `user` and `managed` roles in an Enterprise organization.